**Q: What fields does `modelPicker` take in Claude Code, and which ones can I skip?**

The `modelPicker` setting (v2.1.242 or later), which defines the rows of the `/model` picker, is an object with two fields: an `options` array of rows and an optional Boolean, `replaceBuiltInOptions`, which defaults to `false`.

Each row in `options` requires only `model`. The `label`, `description` and `behavesAs` fields are optional, and `behavesAs` needs v2.1.257 or later.

If you omit `label`, Claude Code titles the row with the built-in name when it knows the model, and with the model ID otherwise. If you omit `description`, Claude Code writes a generic second line for the row.